To edit prompts in Claude Code the vim way, with NORMAL, INSERT, and VISUAL modes, switch the input prompt from its default standard key bindings. One route is the **Editor mode** row in `/config`, which saves your choice to `~/.claude/settings.json`. The other is to edit a settings file directly, and the user, project, local, and managed files all accept it. The key is `editorMode`: use `"vim"` for vim-style editing, or `"normal"` to return to the default.

```json
{"editorMode": "vim"}
```